**How a poll can lose a local session for good**

A polling job against `GET /v1/compliance/apps/sessions/local` (Compliance API, Claude Enterprise) can miss a session with no error raised. The loss occurs when a session's last Claude API call is still being indexed as a run takes place, and the next run's `updated_at.gte` equals that run's time exactly. Once the bound has moved past the call, no later run returns it. The causes are a brief processing delay on new calls and a listed timestamp that can trail real activity, because the list reports `updated_at` as a lower bound.